**We run Claude Opus 5.5 as a coding agent and I'm tempted to give it Haiku helpers to cut the bill. Is that smarter than turning effort down?**

Anthropic's data shows it as roughly equivalent, so compare against lower effort first. On an internal coding benchmark on Claude Managed Agents, Claude Opus 5.5 at `medium` was given Claude Haiku 5.5 subagents and a short delegation prompt. Cost per attempt fell 32%, while the pass rate dropped about 4 percentage points (95% interval 1.3 to 7.1).

A mix of `low` and `medium` effort with no subagents would give about that result at that cost. Claude Haiku 5.5 subagents were therefore an alternative to reducing effort on that benchmark, without improving on it.